**Question:** Can I stop one Claude Messages API call from running web search over and over? I'd like three searches at most.

**Answer:** Set `max_uses` on the tool entry. For the `web_search_20250305` web search tool, this optional field is the maximum number of times the tool can be used in the API request, so a value of 3 gives the cap you want. It takes a number or null, and the minimum is 1, which means 0 is not a valid way to switch the tool off. The limit is scoped to the request that carries it. Put this entry in the `tools` array of `POST /v1/messages`:

```json
{
  "type": "web_search_20250305",
  "name": "web_search",
  "max_uses": 3
}
```